**Q: I'm new to Claude Code. A coworker told me `/doctor` and `/checkup` are the same command, and that it can repair things. True?**

Yes on both counts. Claude Code 2.1.205 turned `/doctor` into a full setup checkup that can diagnose and fix issues, and `/checkup` is its alias.

Two neighboring releases added to what you find there. Version 2.1.206 added a `/doctor` check that proposes trimming checked-in `CLAUDE.md` files by cutting content Claude could derive from the codebase. Earlier, version 2.1.203 removed the "claude command missing or broken" warnings from startup, and they now appear in `/doctor` and `/status` instead.